**Open workflow runs and the archive operation**

An open workflow run makes the result of archiving a Claude Managed Agents (beta) session uncertain. The request might return a 400 error, even with the session in `idle` status, or it might go through and end the run. A session can be `idle` while a run remains open, so status alone isn't enough. First send a `user.message` that asks the agent to stop its runs, or wait for each run to end. Archive after that, once the session is `idle`.